**I saw an "Engineering" plugin in Claude Cowork. I assumed it's just a code review add-on that needs to be hooked into our systems first. Right?**

It's broader than that on both counts. The Engineering plugin for Claude Cowork streamlines five kinds of engineering workflow: standups, code review, architecture decisions, incident response, and technical documentation. Code review is only one of them.

It also doesn't require integrations before it is useful, since it works with your existing tools or standalone. The plugin ships with skills you call by slash command, including `/incident-response` for running an incident workflow and `/standup` for generating a standup update from recent activity. If an admin manages plugins for your organization, it may not be available to you yet.